The `description` field in a SKILL.md file's frontmatter, the metadata block at the top of the file that defines a skill, is the primary mechanism that determines whether Claude invokes that skill. This is the account given by skill-creator, a skill for building and improving other skills in Anthropic's claude-plugins-official GitHub repository. Because the field carries that much weight, skill-creator instructs Claude, after it has created or improved a skill, to offer to optimize the description for better triggering accuracy.